A departed person's scheduled deployments, the agent runs they set for fixed times on a self-hosted Claude Managed Agents server, keep starting sessions in that person's name. Losing a role has the same non-effect as leaving. An administrator ends the runs permanently by archiving every scheduled deployment that the person created. If the person also had the server API key, review the deployments created with that key, which you list by using `server` as the subject.